**What happens to a cause that has no clean fix?** *We change a tool's definition under the same name and aren't on the `inline-tools-2026-09-15` beta. Claude Sonnet 5.5.*

Without that beta, the edit has no natural append-only form, so it still invalidates later `thinking` blocks and the outcome is a decision instead of a code change. A preserved-thinking migration report holds such shapes in "Causes measured and decided", stating what was measured, what keeping the edit costs, and which setting was chosen.

The setting is `"error"` (fail loudly) or `"drop_block"` (degrade, keep serving). Set it explicitly and log `input_transformations` or the 400s. Never run `"error"` in production while a measured but unfixed cause remains.